The head of procurement at a manufacturer keeps hearing that automated assistants belong to the engineering team, and he wonders whether departments like his appear in anyone's plans. The 2026 State of AI Agents Report on claude.com lists the agent types that surveyed organizations intended to build in the next 12 months. After research and reporting at 56%, the order was:

- Supply chain optimization: 49%
- Product development: 48%
- Financial planning and analysis: 47%
- Regulatory compliance: 41%
- Recruitment: 39%
- Vendor procurement: 31%

His own function, vendor procurement, was last on the list, though nearly a third of respondents planned agents for it. The report interpreted the spread across so many functions as a shift toward treating AI agents as enterprise-wide infrastructure rather than department-specific tools.